PostgreSQL 16 or later is the database for self-hosted Claude Managed Agents. The server, `cma-server`, uses it to store its data, which covers agents, sessions and session history. The server can also run with no database. In that case it holds the data in memory, and restarting the server erases everything it was keeping there.